**Leaving a Claude Code session running and returning later**

Work in Claude Code can continue with no terminal attached, which lets you walk away and pick it up afterward. Two commands get you there. If the session is already open, `/background` moves it to the background. If it hasn't begun yet, `claude --bg` starts it that way. Either route produces what Claude Code calls a background session.